**Pre-launch checklist for a Claude browser agent with optional members**

Work through this list before shipping an agent that uses the Claude API's browser use tool, especially when someone has asked for one of its off-by-default member tools.

1. **Model.** Confirm the agent runs on a supported model: Claude Opus 4.8 or later, Sonnet 5 or later, Haiku 5.5, or a Fable or Mythos model.
2. **Product surface.** Confirm the plan doesn't rely on Managed Agents, where browser use is unavailable.
3. **Starting point.** For Python or TypeScript, check that the team looked first at the SDK's browser toolset class (beta), which the tool runner can drive. Hand-written call handling is the other route.
4. **Optional members.** List which of `javascript_exec`, `file_upload`, `read_console` and `read_network` the agent enables. All four stay off unless you turn them on.
5. **Justification.** For each enabled member, verify that the executor (your code that performs the browser actions) implements it and that the task requires it. Remove any member that fails either test.
6. **Syntax.** Check that members are enabled under `configs` on the toolset entry. An agent that needs console output while testing a web page would send:

```json
{"type": "browser_toolset_20260801", "configs": {"read_console": {"enabled": true}}}
```

7. **Credentials.** If `javascript_exec` is enabled, confirm that its sessions contain no credentials. It has the page's full privileges when it runs.